**What data does the IBISWorld plugin give Claude?**

The IBISWorld plugin, listed in the Claude marketplace, gives access to several types of industry information. On the numerical side, its listing names revenue and employment statistics, financial ratios, risk scores, cost structures and trade data. It also names analyst-written insights, so the material includes written commentary as well as figures. The list ends with "other industry statistics", which means the named categories are not presented as the complete set. Someone asking about an industry's cost structure or its risk score is asking for two of the categories that IBISWorld's listing names directly.